**Code Review: Polling Too Early in an MCP Tasks Client (SEP-1686)**

The client under review follows SEP-1686 (Tasks), the Model Context Protocol (MCP) proposal created 2025-10-20 and preserved as a historical record of the experimental tasks feature in the `2025-11-25` specification. The TypeScript here is non-normative pseudocode written against the v1 SDKs.

The submitted code polls as soon as the request has been sent:

```typescript
task = await this.protocol.getTask(this.taskId);
```

**Comment 1.** Having `this.taskId` this early is expected. The client generates the ID, so it can store the value before the response arrives and has no server-assigned identifier to parse out. That is especially useful in asynchronous code.

**Comment 2.** Owning the ID does not make immediate polling the recommended path. The standard approach is to wait for `notifications/tasks/created`, the server's signal that the task is ready. Polling without it is a fallback for constrained environments only. Race the notification against the original response instead, where `result` is the promise for that response and `taskHandler` runs the polling loop:

```typescript
return Promise.any([
  result, // Blocks for result
  (async () => {
    // Blocks for a notifications/tasks/created with the provided task ID
    await this.protocol.waitForTask(this.taskId);
    return await taskHandler(this.taskId);
  })(),
]);
```

**Comment 3.** The race gives graceful degradation. A server without task support sends no notification, so the original response wins. A server with task support typically delivers the notification first, or at roughly the same moment, and polling starts.

**Comment 4.** The wait for the notification needs a limit. On a degraded connection the notification can be lost in transit, so add reasonable timeout behavior and fall back to the original request's response.